**Granting roles/aiplatform.user with gcloud**

`gcloud projects add-iam-policy-binding` grants the Agent Platform User role, which lets an account call Claude on Google Cloud (Google managed):

```bash
gcloud projects add-iam-policy-binding PROJECT_ID --member=PRINCIPAL --role=roles/aiplatform.user
```

Replace `PROJECT_ID` with your project ID. Replace `PRINCIPAL` with `user:` followed by an email address, for example `user:you@example.com`. If you aren't allowed to change the project's IAM (Identity and Access Management) policy, ask an admin to run the command for you.